What set apart the people most confident in judging Claude's output, among 129 Claude Academy participants Anthropic interviewed, was having a reliable collection of methods for validating it. Anyone moving on to harder, more complex work with Claude is advised to identify such practices and workflows of their own. In its Education Report on how people check Claude's work, Anthropic calls this collection a discernment toolkit.